**Notebook** and **Review** for Claude Science are reached through the thread's menu in the new version of projects, which is in beta. Open that menu, select **Claude Science** (or **More**), and then select the one you want. **Notebook** shows the code that Claude ran step by step, and **Review** gives access to the Reviewer, which has Claude check its work.